A developer building a recipe app asks Claude to turn messy family recipes into clean cards. The prompt says "format it neatly," and every card comes back arranged differently, which breaks the app's display.

The prompting technique that fits is constraining with examples: the developer places a sample of the desired output directly in the prompt, and Claude has a concrete shape to follow. It is one of the techniques Anthropic recommends for making Claude's responses more consistent.

```text
Output following this example format:

<recipe>
  <title>Dish name</title>
  <ingredients>- Bullet points</ingredients>
  <steps>Numbered steps.</steps>
</recipe>
```

If the app needed JSON that follows a schema, the structured outputs feature would be the choice instead, unless the developer needs more flexibility than a schema allows.